"So people just get lazy when the output looks nice?" a product manager asks after hearing that Claude.ai users question artifacts less than other replies. Artifacts are outputs such as code, documents and interactive tools. He is about to put that explanation on a slide.

He should present it as unsettled. Anthropic's AI Fluency Index report (February 2026) offered three possible explanations and did not choose among them. First, polished, functional-looking outputs may seem finished, so users treat them as finished. Second, artifact tasks may depend more on aesthetics or functionality than on factual precision, as when designing a UI rather than writing a legal analysis. Third, users may evaluate the work where the study could not observe it: running the code, testing an app elsewhere, or sharing a draft with a colleague. An accurate slide lists all three as possibilities.